Group deletion in the Claude Enterprise Admin API (`DELETE /v1/organizations/rbac_groups/{rbac_group_id}`) affects the people in the group in three distinct ways. Their organization membership stays as it was. The permissions that came from the roles attached to the group are lost. Finally, if a spend limit had been set on the group, it stops applying to them. The request needs the `write:rbac_groups` scope and does not work on `scim` groups, which return 400.